Sofia's agent host can't keep a connection open, so she wants a remote server to call her when an incident opens. She plans to register a plain `http` address and has started sketching her own scheme for proving that calls are genuine.

The webhook delivery mode of MCP Events, a Beta extension of the Model Context Protocol, already defines these protections. The client registers a callback URL through `events/subscribe`, and the server POSTs events to it. Each delivery is signed with a Standard Webhooks HMAC signature, so Sofia needs no custom scheme.

Her `http` address won't do, because callback URLs must be `https`. The server verifies an endpoint before delivering anything to it. It also validates destination IPs to prevent SSRF (server-side request forgery), an attack that tricks a server into sending requests to unintended destinations.